**An interactive canvas for frontend design**

Someone who wants to see a design, react to it and have Claude revise it does not have to do that work through Claude API requests. Anthropic has a product for frontend design outside the API, where Claude produces and reworks designs interactively on a canvas equipped with design tools. That product is Claude Design. Developers generating front ends through the API instead shape the result with system prompt guidance, such as Anthropic's `<frontend_aesthetics>` sample prompt.